An expensive internal prompt experiment at a sailing-weather briefing service runs all weekend on the company's own account. On Monday, marinas that pay for their own briefings get nothing, although none of them has overspent.

The experiment pushed the company's organization to the monthly spend cap of its usage tier. At that point the Claude API refuses all requests from the organization with `enforced_spend_limit_reached`. That includes requests charged to marinas through Linked billing, the beta Claude Platform OAuth feature that bills a customer's own Claude organization, because those requests still run in the app operator's organization. The marinas' traffic didn't cause the outage: usage billed to a customer doesn't count toward the cap. The figure to watch is the usage that the company pays for itself, since exhausting the cap that way blocks paying customers too.